Over several years, the head of product counsel at a payments company has written down his team's review categories and which issues stop a launch. He does not want to retype all of it in an onboarding chat.

The cold-start-interview skill of the product-legal plugin (in Anthropic's claude-for-legal repository) anticipates this. Before the structured questions of Part 2, it tells Claude to ask whether the user has an existing launch review framework, a risk calibration table or prior launch review memos, which can be pasted or shared by file path. If he uploads one, Claude is to read it and extract the framework: the categories, the P0/FYI cuts (what blocks a launch versus what is merely noted) and the house format. Claude then confirms what it found and skips the corresponding detailed questions. Had he answered "no," Claude would ask the questions one at a time.